A workflow run in Claude Managed Agents (beta) is the server's background execution of a workflow, a program the agent writes to run many agents in phases and combine their results. The run draws on agents listed in `workflows.predefined_agents` and on agents the workflow defines for itself. It does not use the roster, the delegate list in `subagents.predefined_agents`. Dynamic workflows work whether or not the agent has a roster, and whether or not it has an advisor. They require the `multiagent_20261001` type, which Amazon Bedrock does not accept.